To find out which devices and browsers are signed in to a Claude account, start from the profile icon at the bottom-left corner of Claude, open Settings, choose Account, and scroll until the list of logins appears. The heading above that list depends on the layout: the updated Settings layout calls it "Where you're logged in," and otherwise it is named Active sessions.